**Q: Verification checks for a market definition slide in the Pitch Agent pitch-deck skill?**

There are three, listed as verification questions in the skill's Content Mapping Reference (`slide-templates.md` in Anthropic's `anthropics/financial-services` repository). The first asks whether every segment carries the appropriate symbol, with ✓ for a segment included in the market's scope and × for an excluded one. The second asks whether key players are correctly assigned to their segments. The third asks whether the definition matches the source methodology, which ties to the reference's mapping guidance that definition text should align with how the underlying sources define the market. A market definition slide, in this reference, is the slide that shows which segments are in and out of scope and why.